The "Cowork monitoring reference" and "Claude Cowork Desktop Security Architecture" are two guides available to people who administer Claude Cowork. The first is a reference on monitoring Cowork, and the second covers the security architecture of Cowork on desktop. Both are in the reference list of Claude Academy's "Set up and govern Cowork" page.